**Runbook: end-of-sprint cleanup of Managed Agents sessions with the `ant` CLI**

Use this procedure when test sessions in Claude Managed Agents have piled up. A session is a running agent instance inside an environment. Listing, fetching, updating, archiving and deleting sessions are ops and inspection calls, typically issued from a shell instead of application code.

**1. Take inventory.** The list operation is paginated.

```sh
ant beta:sessions list --transform '{id,title,status,created_at}' --format jsonl
```

`status` is one of `idle`, `running`, `rescheduling` or `terminated`.

**2. Inspect any session you don't recognize.**

```sh
ant beta:sessions retrieve --session-id "$SID"
```

The object has these fields:

- Identity: `type` (always `"session"`), `id` and the human-readable `title`.
- Times, in ISO 8601: `created_at`, `updated_at` and `archived_at`, which is nullable.
- Setup: `environment_id`, `agent` (the agent configuration) and `resources` (attached files, repos and memory stores).
- Accounting and labels: `metadata`, `usage`, `stats` and `budget` (the spend cap, when one was set at creation).
- State: `status`.

**3. Archive sessions that you may want to read again.**

```sh
ant beta:sessions archive --session-id "$SID"
```

The session becomes read-only. Archiving cannot be reversed, so do not use it on a session that someone intends to continue.

**4. Delete sessions that have no further value.**

```sh
ant beta:sessions delete --session-id "$SID"
```

Deletion permanently removes four things: the session, its event history, its container and its checkpoints. Confirm the value of `$SID` before running step 3 or step 4, since neither can be undone.